Retrieving claude.ai chats, files, and projects and deleting them are separate permissions in Anthropic's Compliance API. An integration that fetches this content uses a Compliance Access Key, a key type created on the API settings page in claude.ai, that holds `read:compliance_user_data`. Removing chats, files, or projects calls for a Compliance Access Key with a different scope, `delete:compliance_user_data`.